**System requirements for the Spring AI Java MCP server quickstart**

The Spring AI-based Java quickstart for building a Model Context Protocol (MCP) server lists two system requirements: Java 17 or higher installed, and Spring Boot 4.1.x or higher. Project setup begins with the Spring Initializer at https://start.spring.io/, which bootstraps the project. After that step, the developer adds the MCP server dependencies and application properties and then writes the weather service.